**`GitHubContext` and strict TypeScript in claude-code-action**

`GitHubContext` is a discriminated union type in the claude-code-action codebase, which implements Claude Code Action. Code has to call `isEntityContext(context)` before it accesses entity-specific fields such as `context.issue` or `context.pullRequest`. The codebase also uses strict TypeScript with `noUnusedLocals` and `noUnusedParameters` enabled, which means that the typecheck fails on unused variables. That check is run with:

```bash
bun run typecheck       # TypeScript type checking
```